Priya administers her company's Anthropic organization and keeps a spreadsheet of which workspaces each workload identity federation rule has been switched on for. The spreadsheet goes stale whenever a colleague changes something, and she wants the live answer instead.

The Claude API's List Federation Rule Workspaces endpoint, one of its beta organization endpoints, gives that answer. It lists the workspaces where one given federation rule is enabled, and it is called with a GET request:

```
GET /v1/organizations/federation_rules/{federation_rule_id}/workspaces
```

Priya puts the rule's ID in place of `{federation_rule_id}` and authenticates with an OAuth access token that has the `org:admin` scope, since Admin API keys are not accepted. The list covers explicit per-workspace enablements only, so for a rule that uses `applies_to_all_workspaces` or a legacy single `workspace_id`, she checks those fields on the rule itself.